**I keep switching to the browser to see whether my pull request's checks passed. Could a Claude Code mod show that under the prompt for me?**

It can. Start a timer in a `session.start` hook, run the `gh` command once a minute, and write the result to the status line:

```javascript
on('session.start', async ($, e, next) => {
  $.clock.every(60_000, async () => {
    const status = await $.process.run(['gh', 'pr', 'checks', '--json', 'state'])
    $.ui.status('checks: ' + summarize(status.stdout))
  })
  return next(e)
})
```

You write `summarize` yourself, to turn the command's JSON output into a few words. The hook returns without waiting for the timer, so the session starts right away. The first line appears one minute later, showing `⚠`, the mod's name, `checks:` and your summary, and it's replaced once a minute after that.